Model ID swaps are one part of `/claude-api migrate`, the `claude-api` Agent Skill's subcommand for upgrading code to a newer Claude model. The swaps span all of the skill's supported languages and include typed SDK constants, for example:

```text
Model.CLAUDE_OPUS_4_8 → Model.CLAUDE_OPUS_5_5
```

Before it edits a file, the subcommand classifies that file as a caller, a model definer or an opaque string reference.